**Q: Salesforce had early access to Enterprise Frontier Safeguards, correct?**

Correct. In an interview Anthropic published on December 18, 2026, Meir Amiel, Salesforce's President and Chief Trust and Infrastructure Officer, said Salesforce was part of the private beta of Claude's Enterprise Frontier Safeguards. What he found encouraging was that Salesforce and Anthropic had been able to work together on security and privacy capabilities "at the architecture level, not just the policy level." His example was automated review, which he described as designed to be machine-only and ephemeral. Anthropic's note at the end of the article stated that Enterprise Frontier Safeguards was by then in public beta.